`CLAUDE_GATEWAY_PROXY_IS_EGRESS_BOUNDARY` is a variable added in Claude Code 2.1.277 for Claude apps gateways whose only egress, meaning their only way out to the network, is a forward proxy. It is enabled with the value `1`:

```
CLAUDE_GATEWAY_PROXY_IS_EGRESS_BOUNDARY=1
```

Once it is set, every outbound request hands the hostname to the proxy rather than resolving that hostname locally.